The Compliance API chat list (List chats, Claude Enterprise only) comes in two forms. With no `user_ids[]` parameter, which is the default, it is organization-wide: it spans every chat that the key covers, sorts by either `created_at` or `updated_at`, and pages forward only. With 1–10 `user_ids[]` values it is user-filtered: the sort is always `created_at`, and both `after_id` and `before_id` work as cursors. The `project_ids[]` filter belongs to the user-filtered form alone.